**Measuring dropped reasoning on a cloud platform**

How does a team on Google Cloud Vertex AI or Amazon Bedrock learn whether history edits are discarding `thinking` blocks on a preserved-thinking model like Claude Opus 5.5? It sends requests with the client the account already uses and inspects `input_transformations` in each response. The Python replay tool used on the Claude API is unavailable for this traffic, because captures from either platform cannot be replayed by `drop_block_probe.py`.